**Q: Some of my test cases have Claude write regular expressions, and honestly I can't eyeball whether a regex is well-formed. Can my grader do it for me?**

Yes: have Python compile the pattern with the `re` module. The Claude Academy course "Claude with Google Cloud's Vertex AI" validates regex output in its code grader like this:

```python
import re

def validate_regex(text):
    try:
        re.compile(text.strip())
        return 10
    except re.error:
        return 0
```

When `re.compile` accepts the stripped text, the function returns a perfect 10. When it raises `re.error`, the regex is invalid and the score is 0. A pattern that compiles may still match the wrong things, and accuracy against the task is what the course's model grader evaluates.